The total loss test, step 9.5 of the fictional Acme Insurance manual in the desk_agent eval (Anthropic's claude-cookbooks), multiplies the adjusted repair cost by 1.10, the supplement reserve, and compares it with a percentage of ACV, the vehicle value the step computes. At or above the threshold, the vehicle is a total loss. The threshold is 75%, or the section 3.5 figure for the state where the vehicle is garaged if higher. Rental and salvage handling stay out. A total loss makes the vehicle amount ACV plus sales tax on ACV plus the title fee; otherwise it is the adjusted repair cost.